**I'm new to this and mostly live in my inbox. My company has Claude hooked up to Microsoft 365, so what can it handle for mail and meetings?**

If write tools are turned on in Claude's Microsoft 365 connector, Claude can draft email, send it and organize it. It can also manage the events on your calendar and change your mailbox settings. Write tools are the connector's capabilities for taking action, as opposed to reading and searching. They are offered for Team and Enterprise accounts, and members can use them only after a Microsoft Entra administrator consents to the updated permission set and an admin turns them on for the organization.